Some job postings name a salary and many don't, so a recruiting aggregator's developer marked the salary field with `nullable` in the extraction schema. That schema ran for months on Claude Opus 5.5. On Claude Opus 5.6 the first request came back with a 400 error.

`nullable` is not part of JSON Schema. With structured outputs or strict tool use, the two features that constrain a response or a tool call to a schema, Claude Opus 5.6 returns a 400 error for most keywords outside JSON Schema. Acceptance by Claude Opus 5.5 is no guide, because it takes some keywords that the newer model rejects. The fix is to remove or replace `nullable`. The developer should then search every output schema and strict tool definition for other nonstandard keywords, since `nullable` is only one example.